Dense documents, screenshots and computer use are the cases where finer image detail pays off on Claude; for other work it may only add tokens. A 3840x2160 px image, for example, takes 4,784 visual tokens (28×28-pixel patches) on Claude 4.7 and later models against 1,560 on standard-tier models, about three times as many. Shrinking images in the application first holds that cost down, cuts latency and eases coordinate-based workflows. The extra detail, and the token increase of up to roughly threefold, come from the high-resolution tier.